A comment you sent to Claude on a Claude Code artifact (a page published from your session to claude.ai) can sit unanswered, with `Comments are waiting on Artifact: <name>` in the terminal or with no notice at all, since it isn't guaranteed for each comment. One cause is the session's permission mode. Automatic replies, introduced with comment watching in Claude Code v2.1.228 and later, are paused while the session is in plan mode. To get the answer, switch out of plan mode and then ask Claude to read the thread and reply.